Liam leads a small team that has started using AI review helpers. One teammate points them at the whole repository every day, and another only remembers them after the pull request is already open. Liam wants a few habits to write in the team handbook.

The README of Anthropic's PR Review Toolkit plugin (`pr-review-toolkit`) offers five tips for its agents. Be specific and target particular agents for a focused review. Use them proactively, before creating a PR and not after. Address critical issues first, since the agents prioritize their findings. Iterate by running them again after fixes to verify the result. The last tip is a warning against over-use: focus on changed code, not the entire codebase.

The warning covers Liam's first teammate, and the timing tip covers the second.